**Q: One of my custom Claude Code agents is slow and should never hold up the foreground. Can I make that permanent? And how do I stop it if it goes off track?**

Claude Code 2.1.49 (February 19, 2026) introduced both pieces. Agent definitions gained a setting that makes the agent always run as a background task:

```
background: true
```

With that line in the definition, you don't have to decide each time the agent runs.

For stopping, the release added a Ctrl+F keybinding to kill background agents. It came with two-press confirmation, so a single press was not enough: you pressed Ctrl+F and then pressed it again to confirm.